When a generated mini-game turns out badly, a machine learning engineer cannot tell which step of his pipeline went wrong. Sett faced a similarly complex creative task in producing playable ads, the interactive ads mobile studios use to acquire users. While implementing Claude, with Opus 4.5 as its core model, Sett invested significant effort in building evaluation systems. Its method, described in Anthropic's case study, was to break the creative task down into component sub-evaluations, so that performance could be measured at each stage. The case study notes this investment alongside an implementation that moved quickly once Sett had decided on Claude.